Expedited removal of a Model Context Protocol (MCP) feature, the shortening of the twelve-month deprecation floor for an active security risk, requires Core Maintainer approval under the governance decision process. SEP-2596 (created 2026-04-17) gives two places to record that approval. It goes in the deprecation SEP itself, or, if the risk surfaces after that SEP is already Final, in a short expedited-removal SEP that references the deprecation SEP.